**Estimating costs for Claude Platform on AWS. Does the price depend on where inference runs?**

It does. Claude Platform on AWS supports two inference geographies, and they are priced differently. With US, inference stays within US data centers and a 1.1x pricing multiplier applies. With Global, standard pricing applies, and inference can route to any Anthropic-operated data center worldwide.

For your estimate, multiply the US-pinned share of traffic by 1.1 and leave the Global share at standard rates. A request selects its geography with the `inference_geo` parameter, which Claude 4.6 and later models support; earlier models return a 400 error. A request that omits the parameter uses the workspace's `default_inference_geo` if one is configured, and `global` otherwise.